# Memo: Compose upgrade mistakes that raise no error in self-hosted Claude Managed Agents

To: operators who run Docker Compose upgrades

Some recovery shortcuts let the stack start while something has been lost. "Old" and "new" below refer to the Compose directories of the two releases.

**An empty database.** `keep-names.sh` writes your database and volume names into `.env`. If they are absent, Compose halts with `required variable CMA_PG_USER is missing a value`. Supplying that one variable yourself, or a wrong volume name, starts the stack with an empty database. Rerun the script, and edit the old `.env` by hand only when its error requests a name.

**Default settings.** To rerun the script, use a terminal set up as for preparing the new release. Run `docker compose up -d` in the old directory, since the script reads the old containers, and then run this with the new directory's full path:

```bash
sh "<new-directory>/keep-names.sh" && cp .env "<new-directory>/"
```

If the script failed or never ran the first time, `cp compose.config.yaml "<new-directory>/"` is also needed. A server that lacks the file uses default settings and gives no warning.

**Lost edits.** The preparation commands replace the new `.env` and `compose.config.yaml` on every run, so save your edits before retrying in the same terminal, and reapply them to each overwritten file afterward. After a `keep-names.sh` or `cp` failure, follow the error and repeat only those two commands from the old directory, because extracting the archive again erases fixes to the new `docker-compose.yml`. A `tar` failure is different: fix the cause and rerun everything.

Finish from the old directory with "Start the new release", which stops the old stack first.